**Where `Subagent spawn limit reached` came from**

The error `Subagent spawn limit reached` appeared in Claude Code when Claude tried to spawn more subagents through the Agent tool than a session's total allowed, which was 200 by default. That total was governed by `CLAUDE_CODE_MAX_SUBAGENTS_PER_SESSION`. Version v2.1.224 removed the variable, so a leftover entry in a shell profile or settings file has no effect from that release on. Subagents remain bounded by how many can run at once and by how many layers deep they can nest.